# Developers and users: two sets of duties for MCP credentials

The plugin-dev toolkit for Claude Code plugins closes its authentication reference for Model Context Protocol (MCP) servers with separate best-practice lists for the people who build plugins and the people who use them.

| Topic | Plugin developer | Plugin user |
|---|---|---|
| OAuth | Prefer it when the service supports it | Review OAuth scopes before authorizing |
| Environment variables | Use them for tokens and document every required one in the README | Set them before using the plugin |
| Git | Never commit credentials | Don't commit `.env` files |
| Other duties | Provide setup instructions with examples, use HTTPS/WSS only, test authentication thoroughly | Keep tokens secure and private, rotate them regularly, use different tokens for dev and prod |

On OAuth, variables and git, the two lists mirror each other. The developer names the variables and the user fills them, and neither side puts secrets into version control.

The reference also has a list of prohibitions. Tokens must not be hardcoded in headers, as in `"Authorization": "Bearer sk-abc123..."`, and they must not be committed to git, shared in documentation or stored in plugin files. Tokens and sensitive headers must not be logged, and plain HTTP must not stand in for HTTPS.

How much setup a user faces depends on the method that the developer chooses. The reference pairs OAuth with cloud services and calls it the easiest for users. Bearer tokens suit API services, environment variables suit stdio servers, and dynamic headers, produced by a helper script, suit complex auth flows.